An administrator at an engineering consultancy opened a machine sign-in rule to every workspace in the organization. She assumes the automation behind it can now obtain credentials anywhere, including the new analytics workspace.

One more condition applies. In the Claude API's beta organization endpoints, a federation rule (`BetaFederationRule`) mints an OAuth access token for a target service account, scoped to a single workspace. For rules enabled via `workspace_ids` or `applies_to_all_workspaces`, the target service account must be a member of the workspace that the token is scoped to. The account is implicitly a member of the default workspace, so that workspace needs no extra step. For the analytics workspace, she has to make sure the service account is a member.

Rules that carry only the legacy `workspace_id` binding are the exception: they do not enforce this membership.